`individual-recording-change` is the Zoom Video SDK for Web event that apps listen to in order to handle consent for individual recording. The React example in the partner-built Zoom plugin (anthropics/knowledge-work-plugins) pairs it with a consent dialog. Pressing Accept awaits `recordingClient.acceptIndividualRecording()`, pressing Decline awaits `recordingClient.declineIndividualRecording()`, and either way the dialog is hidden afterwards.

```typescript
const acceptConsent = async () => {
  await recordingClient.acceptIndividualRecording();
  setShowConsent(false);
};

const declineConsent = async () => {
  await recordingClient.declineIndividualRecording();
  setShowConsent(false);
};
```